A developer whose Zoom integration has stopped working usually needs to know where it broke and which reference material applies, rather than read all of Zoom's documentation. The partner-built Zoom plugin for Claude, published in anthropics/knowledge-work-plugins on GitHub, has a slash workflow for this job. It narrows the problem to a failure point and then sends the user to the matching Zoom references. That workflow is `/debug-zoom`, and the file that defines it is `partner-built/zoom-plugin/skills/debug-zoom/SKILL.md`.